Asana's AI agents are built around roles or types of work, for example content writer, insights analyst, project manager, work intake specialist, campaign analyst, or campaign coordinator. Each one comes with pre-built skills based on Asana's research into how its customers do that work, plus the integrations it needs, such as HubSpot or a document drive. Humans design the teams they work on, and every Asana employee gets a list of recommended agents they can use to augment their teams' goals.